Outdated vault credentials are those that you replaced or removed after taking a backup of self-hosted Claude Managed Agents. Restoring that backup puts them back, since the restored database contains the secrets you had at backup time. The server is able to use them from the moment it starts. Revoke each earlier credential at the service that issued it, as part of the steps that come before you start the old server.